Model aliases such as `claude-opus-5-6` are accepted in the `model` field of a Claude API request, alongside the exact model IDs listed in the models documentation.

```json
{ "model": "claude-opus-5-6" }
```

Either kind of value fixes a 404 `not_found_error` that was caused by a wrong model ID. A correct name can still get a 404 if the model isn't available to the organization; `GET /v1/models` shows which models the organization can use.